Signed commits are what a reporter is asked to use when invited to fix a valid and simple bug in the Claude Cookbooks through a pull request (PR). If the bug is valid but complex, the drafted reply acknowledges it and says it's on the radar instead, and if a fix has already landed, the reply cites that PR or commit. In each case Claude thanks the reporter and verifies the problem where possible. This branching is set out in the review-issue command (`.claude/commands/review-issue.md`) of anthropics/claude-cookbooks.